Printing a change history for a Claude Managed Agents agent takes each version number together with the time it was updated. Those two values are the `version` and `updated_at` fields of the items in the agent's version list, and `updated_at` can be formatted with `.iso8601`. A Ruby program gets all the items by passing the agent's ID to `client.beta.agents.versions.list` and iterating with `auto_paging_each`.

```ruby
history = []
client.beta.agents.versions.list(agent.id).auto_paging_each do |item|
  history << [item.version, item.updated_at.iso8601]
end
```